**What actually happens when the agent calls one of my wrapped MCP tools?**

*I'm new to Claude Managed Agents and can't picture the round trip with a self-hosted sandbox. Is there a special MCP event I should look for?*

The call uses the ordinary custom tool events. In Managed Agents (beta), a tool from an MCP (Model Context Protocol) server that you declared as a custom tool gets called just as any other custom tool would. The sequence has three steps:

1. An `agent.custom_tool_use` event comes from the agent.
2. Your worker, running in the sandbox, passes the call to the server on your network using the MCP session it holds open. It does so only if the call is allowed.
3. Whatever the server answers, the worker posts as the `user.custom_tool_result`.